For file-by-file feedback on code changes, a Claude Code slash command can gather the changed file names itself before Claude processes the prompt:

```markdown
Files changed: !`git diff --name-only`
```

The frontmatter sets `allowed-tools: Read, Bash(git:*)`, covering file reading and git. Claude is then told to check every file for code quality and style, potential bugs or issues, test coverage, and documentation needs, and to comment specifically on each one. The command-development skill in the plugin-dev plugin calls this design the "Review Pattern".